**I've rotated my key twice and my front-end app still gets `CORS requests are not allowed for this Organization`. Which header am I missing?**

None, and new keys won't help either. Although the Claude API delivers this message with a 401, your credential is not the issue. Browsers add an `Origin` header to the request, and a setting on your organization or workspace blocks requests that come directly from a browser.

Nothing you alter in the browser request gets past that block. Move the call to a back end that you run: the front end talks to your server, and your server sends the request to the Claude API.